**Different dataset for every agent run**

*Short version: self-hosted sandboxes, each session needs its own inputs. Steps?*

For Claude Managed Agents (beta) with one self-hosted sandbox per session, launched by a spawn script or the SDK poller, there are three steps:

1. Put references to the inputs, for example an S3 path or a commit SHA, in the session's `metadata` field.
2. In your spawn script or `--on-work` handler (the code that `ant beta:worker poll --on-work` calls for claimed work), fetch the session with `GET /v1/sessions/{session_id}` and read `metadata`. This fetch is required because the claimed work item includes the session ID without the metadata.
3. Place the files in the working directory before any tool runs.

All three steps are yours, since Anthropic mounts neither files nor GitHub repositories into self-hosted sandboxes.